Some AI models work with many different humans at once, hold credentials of their own, and live where a team's work takes place. At Anthropic, that place is inside team collaboration tools like Slack. These models also have their own memory and skills, much as regular agents do. Anthropic's article "Building effective human-agent teams" refers to them as "multiplayer agents."